`group_id` and `group_type` look alike, but Claude API version `2026-10-21` replaced them in separate parts of the Admin API.

* `group_id` gave way to `rbac_group_id` on RBAC (role-based access control) group members and in the response to removing a member.
* `group_type` gave way to `group.type` on organization rate-limit entries, on workspace rate-limit entries, and in the response to setting a workspace's rate limits.

Neither old field is returned under that version.